**Worked example: one person, three content concerns about Claude**

Marta runs a cycling website with route photos and ride videos, and she also uses Claude. Anthropic offers controls for both roles. Site owners can control what appears in Claude outputs that use web search, while users and members of the public can report problematic content that another user shares publicly or that they receive in a Claude output.

*First concern: her media.* Marta would like her photos and videos left out of Claude web search. As the site owner, she writes robots.txt rules, which set what crawlers may access, to block those files. Anthropic's search partners index an image or video only when their bots are allowed to crawl it, so blocking the files prevents access. The method applies to images and video, which matches her case.

*Second concern: an outdated route page.* Its URL already turns up in Claude outputs. Marta emails Anthropic to request that access to the URL be blocked, which is possible for any content type. She must prove ownership, so she attaches her domain registration payment receipt. An ICANN registration, a WHOIS lookup result, an SSL certificate or use of a domain-specific email address could also serve as proof.

*Third concern: someone else's shared conversation.* She opens a publicly shared Claude conversation and finds problematic content. She clicks the "report" button on the shared content. Anthropic's standalone reporting form is the other route, and either one covers anything within a shared conversation.